**Q: Which models and clouds accept `clear_at: "next_user_message"`?**

Turn-scoped system messages, the one-turn system instructions that this value creates, are in beta on the same models and platforms as other mid-conversation system messages in the Claude Messages API. Send the `mid-conversation-system-clear-at-2026-08-21` beta header.

The models are `claude-fable-5-2`, `claude-mythos-5-2`, `claude-fable-5-1`, `claude-mythos-5-1`, `claude-fable-5`, `claude-mythos-5`, `claude-opus-5-6`, `claude-opus-5-5`, `claude-opus-5`, `claude-sonnet-5-6`, `claude-sonnet-5-5`, `claude-haiku-5-5` and `claude-opus-4-8`.

The platforms are the Claude API, Amazon Bedrock, Claude Platform on AWS, Claude Models on Google Cloud (both Anthropic managed and Google managed), and Microsoft Foundry. On Amazon Bedrock's `bedrock-runtime`, access is through InvokeModel only, not Converse.